A public relations specialist suspects that his press release makes a performance claim nobody has backed up, and he does not want that concern buried among notes on commas and capital letters. The brand-review skill in Anthropic's marketing plugin, from the knowledge-work-plugins repository, tells Claude to keep such concerns apart. Any legal or compliance concerns are listed separately, in a part of the review called Legal/Compliance Flags, together with recommended actions. This is the last of the review's four parts, following Summary, Detailed Findings and Revised Sections. The skill's description names screening for unsubstantiated claims, missing disclaimers and other legal flags as one of its uses, and its severity scale rates an issue that contains compliance risk as High.